Deleting a routed chat in unified Claude doesn't remove every record of how it was routed. One item is stored in two places, alongside the chat and in Anthropic's usage records, and the usage-record copy remains after the chat is gone. That item is the router classification made by Auto, the model router available in beta to Enterprise plan organizations.